**Tool consolidation when defining tools for Claude**

Consolidation means grouping related operations into fewer tools. Instead of defining `create_pr`, `review_pr` and `merge_pr` as three entries in a Claude API request's `tools` parameter, define one tool whose `action` parameter selects the operation. A smaller number of more capable tools reduces ambiguity in tool selection and makes the tool surface easier for Claude to navigate.